A lab manager has instrument results stored as nested JSON, and a colleague wants them as a plain table with rows and columns. She needs written instructions for getting from one shape to the other.

Those instructions are in the flattening guide of the instrument-data-to-allotrope skill, part of the Bio-Research plugin in Anthropic's knowledge-work-plugins GitHub repository. The file is `bio-research/skills/instrument-data-to-allotrope/references/flattening_guide.md`, titled "Flattening ASM to 2D CSV". ASM is the hierarchical JSON form of the data, and the guide explains how to convert it into flat 2D tables in CSV. It names three destinations for those tables: import into a LIMS (laboratory information management system), spreadsheet analysis and data engineering pipelines. The guide covers the row rule, column naming, worked cell-counting and plate-reader examples, data cubes and standard column sets for each technique.